**Where is the setting to disable thinking for my agent in Claude Managed Agents? I can't find it.**

There isn't one. In Managed Agents, thinking (Claude's reasoning before it answers) is always on. To get faster or cheaper responses there, lower the effort on the agent's model.

Turning off thinking belongs to the Messages API alone: you call `/v1/messages` with the `thinking` parameter and set `thinking.type` to the value the model accepts. Only select models allow it. In the Python SDK, a request to Claude Haiku 5.5, which accepts `disabled` at `high` effort or lower, includes these arguments:

```python
model="claude-haiku-5-5",
thinking={"type": "disabled"},
```